A person might ask Claude where to surf, when to go, or how the wind and waves are looking at a particular spot. Questions like these are the intended trigger for one component of the Supersurf plugin. Working from Supersurf's forecasts, that component has Claude give the where and when of surfing, along with a spot's forecast, its tides and the surf schools nearby. The component is named supersurf-forecast.